Before approving a network control for Claude, a security lead at a game studio lists the ways her colleagues connect. Writers use the browser, producers use the desktop app, and programmers call the API from scripts. She worries that a control covering only the website would leave the other routes open to personal accounts.

Tenant Restrictions, a feature for members of Enterprise plans and Console organizations, support four authentication methods: web access at claude.ai, desktop/app access, API key authentication and OAuth token authentication. The studio's proxy adds the `anthropic-allowed-org-ids` header, a list of approved organization UUIDs, to Claude traffic, and Anthropic blocks organizations that are not listed. Every route on her list is among the supported methods, so the writers, producers and programmers all fall under the same allowlist.